**Moody's Credit MCP: An Overview**

Moody's Credit MCP is a credit data offering listed on the Claude marketplace at claude.com/marketplace/plugins/moodys-analytics. The listing carries the tagline "Risk insights, analytics, and decision intelligence," and it includes an "Add to Claude" link through which the product can be added to Claude.

The listing states the product's purpose in one sentence: Moody's Credit MCP powers AI applications and analytics workflows with the GenAI-ready data and research needed for comprehensive credit analysis. To do this, it provides a unified layer across the core categories of credit data that are commonly used in risk assessment. That layer offers three kinds of content: financial analysis, default risk metrics and qualitative insights.

Several ingredients go into the layer. The first is information about entities, such as their financials, ownership and management. The second is the proprietary ratings and research of Moody's Ratings. The third is probability of default metrics. All three are enhanced by unstructured data, for which the listing gives company filings, earnings transcripts, news and macroeconomic trends as examples.

The case for combining these materials is made in the listing's own terms. It says that by bringing structured and unstructured credit inputs together in a single interface, Moody's Credit MCP enables faster data-to-insight workflows. According to the listing, this supports credit assessment that is more rigorous and consistent, along with continuous monitoring of entities, markets and portfolios.